# Planning note: a second Entra tenant needs Claude API access

Our production tenant already federates with the Claude API through Workload Identity Federation, in which Azure workloads exchange Microsoft Entra ID tokens for Anthropic access tokens. A subsidiary runs in a separate Entra tenant and wants the same arrangement.

**The audience does not carry over.** Entra issues a token only when the requested audience exists in the tenant being asked. The subsidiary's tenant therefore gets its own app registration and service principal representing the Claude API. This comes first, since token requests cannot succeed without it, and it happens once: all of the subsidiary's workloads share it.

```bash
APP_ID=$(az ad app create --display-name claude-api-federation --query appId -o tsv)

az ad app update --id "$APP_ID" \
  --identifier-uris "api://$APP_ID" \
  --set api.requestedAccessTokenVersion=2

az ad sp create --id "$APP_ID"
```

We keep the `api://` URI. An `https://` URI must belong to one of the tenant's verified domains, so `https://api.anthropic.com` is unavailable in most tenants.

**The issuer changes.** The subsidiary reads its tenant ID from **Microsoft Entra ID → Overview → Tenant ID** in the Azure portal. Its v2.0 tokens will carry the issuer `https://login.microsoftonline.com/<TENANT_ID>/v2.0`, and each federated tenant has a separate issuer record at Anthropic. The same ID shows up in the `tid` claim. A rule may check `tid` as defense in depth, although the issuer URL already fixes the tenant.

**Three grants are needed.** Someone must be able to create the app registration and service principal in the new tenant. Someone needs rights in the Azure subscription to assign managed identities, or to configure Entra Workload Identity for Azure Kubernetes Service. Finally, a Claude Console user must be allowed to create service accounts, federation issuers and federation rules for the Anthropic organization.